**Q: How can I tell if it's the right moment to enter a market?**

Anthropic's Founder's Playbook suggests using Claude to listen for early indicators. Follow subreddits and LinkedIn groups where your problem is already being discussed, and note the exact language users choose for it. Ask Claude for analogous markets where a similar problem was solved, along with what worked and what didn't. The guide's exercise is then to have Claude identify three external trends, whether regulatory, technological, or demographic, that could significantly affect your market in the next two years. Claude should assess each as a tailwind or a headwind, meaning a help or a threat, for your specific hypothesis.